During a handover, Marcus, a support team lead, gets a note from a departing colleague that gives only the identifier of one matter Anthropic opened for review. He needs that single record and doesn't want to page through everything else to find it. The beta Compliance API on the Claude Platform has an endpoint for exactly this, Get Review Case, which reads one review case:

```
GET /v1/compliance/review/cases/{case_id}
```

Marcus puts the identifier from the note in place of `{case_id}` in the path. The separate List Review Cases endpoint, `GET /v1/compliance/review/cases`, returns the cases of every organization his API key can reach, newest first by default. With an ID already in hand, Get Review Case returns just the one he was told about.